An invoice retrieval agent runs in a container with tight outbound network rules, and its team has switched off script execution for Claude. They believe that leaves no way to run page scripts or read local disk.

Two URL schemes remain open in the browser toolset of the Anthropic Python and TypeScript SDKs (beta), since the SDK doesn't check schemes. A `file:` URL gives Claude a way to read files on the browser host. A `javascript:` URL executes script in the current page, and turning `javascript_exec` off doesn't prevent that. Egress rules on the container stop neither.

The team's driver, the code operating the browser, has to refuse both schemes, along with any other it doesn't intend to open. Allowing only `http` and `https` suits most drivers. A URL policy (`url_policy`, or `urlPolicy` in TypeScript) can refuse such a `navigate` URL by raising `ToolError`.